**Q: Deleted knowledge doc in Claude Security. Can I tell which version was live when it went?**

Usually. Look at `previous_memory_version_id` on the `claude_security_knowledge_document_deleted` activity, which the Claude Compliance API returns from `GET /v1/compliance/activities` when a knowledge document is deleted from a Claude Security scan project. That field holds the document's current version at the moment of deletion, an ID like "memver_...", and it links the event to the document's version history.

The field is optional and nullable: it is absent when it could not be confirmed which version was deleted. Note the name as well. The created, updated and version-restored activities for knowledge documents use `memory_version_id`, while the deleted activity has `previous_memory_version_id` instead.